**Only the primary thread consults the advisor**

The primary thread of a Claude Managed Agents session (beta header `managed-agents-2026-04-01`) is the only thread that can consult the advisor, the stronger model named by the roster's `{"type": "advisor", "model": ...}` entry. When the roster also lists specialists, the agents that a coordinator delegates to, the primary thread spawns them to do their work, and they run with no advisor of their own. The advisor entry serves the coordinator and is not passed down to its team.